The Claude Code ROI guide in the anthropics/claude-code-monitoring-guide repository recommends four ways to draw insight from metrics. Session count with pull request (PR) count measures conversion from Claude sessions to completed work. Token usage patterns with commit frequency show whether high token usage correlates with code quality. Code edit tool decisions track developer confidence in Claude's suggestions. Cost per PR is calculated by dividing total costs by PR count over a time period. The guide's key insight is that the built-in metrics work best when combined with existing Git and project management data.